Field monitor's search step, the first in this Claude Managed Agents quickstart's prompt, directs the agent to arXiv, Hacker News, lobste.rs and high-signal blogs. The blogs it names are those of OpenAI, Anthropic and DeepMind, along with the well-known substacks. A post is kept when it matches the given topic and falls inside the lookback window, the recent period being scanned. That window is 7 days by default.